When the weather service behind a crop-spraying planner goes down, the app's code catches the exception, logs it and sends Claude only the lookups that worked.

Skipping a failed call is wrong on the Claude API. The replying `user` message needs one `tool_result` block for every `tool_use` block (tool request) in the response, whether or not the tool succeeded. A failure or an invalid call is flagged with the optional `is_error` field set to `true`, and the error message can go in `content`:

```json
{
  "type": "tool_result",
  "tool_use_id": "toolu_01A09q90qw90lq917835lq9",
  "content": "ConnectionError: the weather service API is not available (HTTP 500)",
  "is_error": true
}
```

A further `tool_use` block for the same tool may follow an error result, so the planner's loop should cap the number of retries it allows.